`ENABLE_TOOL_SEARCH` turns MCP tool search off in Claude Desktop on 3P for providers with no custom base URL, such as the Claude API, Amazon Bedrock, or Google Cloud's Agent Platform. Set it to `false` in the `env` block of Claude Code managed settings on the device. New managed settings can replace Claude Desktop's policy, including the sandbox, so add the key by following the procedure called "Add a key to Claude Code managed settings".